The patients of a regional hospital are covered by many different insurers, and the manager of its revenue-cycle team (the staff who handle billing and collecting payment for care) is tired of working out which insurer to ask about each claim, what details that insurer wants, and how to read each differently shaped answer.

According to its listing in the Claude marketplace, the Substrate Claim Status plugin handles those three steps. Substrate routes each claim inquiry to the appropriate payer, meaning the party responsible for paying the claim. When needed, it requests payer-specific matching information. It then returns what the listing calls "concise normalized results," intended for authorized revenue-cycle teams. The manager's staff can make these checks from inside Claude, provided they have a Substrate account, which the listing says is required.